A gym chain's member assistant has the class timetable link in its system prompt and gets trainer profile links through the MCP connector, a server-side tool. Every link is visible to Claude, yet the web fetch tool opens none of them.

Visibility is not enough. On the Claude API, web fetch cannot open a URL that appears only in the system prompt, only in Claude's own output, or only in results of other server-side tools such as code execution, the MCP connector or tool search. Allowed sources are user messages, client-side tool results, and previous web search or web fetch results.

For the timetable, the fix is to include the URL in a user message as well:

```json
{
  "role": "user",
  "content": "When is spin class on Friday? Timetable: https://example.com/timetable"
}
```

A profile link likewise becomes fetchable only once it appears in one of the allowed sources, for example a user message.